**A colleague told me Efficient mode dials down every Claude product we have. We're on Claude Enterprise and I don't want to turn it on if that's true.**

Your colleague overstated it. **Efficient mode** applies to unified Claude, the experience that brings chat and Claude Cowork together in one conversation on web, desktop, and mobile. Other products aren't affected by it.

Within unified Claude, Efficient mode does two things. It keeps usage on Sonnet and Haiku models, and it starts new sessions at low effort. Effort matters for cost because lower effort uses fewer tokens than higher effort. You also don't have to enable it for everybody: Claude Enterprise lets you apply Efficient mode to the whole organization or only to specific custom roles.